**I review a lot of design docs. Am I right that html-plan goes from what the user sees, to the mechanism, and only then to actual code?**

You have the order right. Below its Title, a page from the html-plan community plugin has three levels, each with its own question and its own kind of display.

Level 1 asks "What can someone now do or see?" and shows a UI mockup or a state machine. Level 2 asks "How does that work?" and presents a call stack, a schema or a snippet. Level 3 asks "Where?" and shows the code.

A small snippet can therefore turn up at level 2 to explain a mechanism, while the code that locates the change sits at level 3.